# The shape of a Claude Enterprise cost report response

`GET /v1/organizations/analytics/cost_report` is a legacy endpoint that reports an organization's cost over a date range. It serves organizations on a Claude Enterprise plan and needs an API key with the `read:analytics` scope. New integrations should call `GET /v1/organizations/analytics/cost` instead. The request may carry an `anthropic-version` header, which is optional.

The response nests in three layers.

**The envelope.** Five fields sit at the top level: `data`, `data_refreshed_at`, `has_more`, `next_page` and `organization_id`. The cost figures live in `data`.

**Time buckets.** Each element of `data` covers one `bucket_width` interval (a minute, an hour or a day), and the oldest comes first. An interval with no data still gets a bucket, with an empty `results` list. One page holds no more than `limit` buckets. A bucket's boundaries are RFC 3339 timestamps: `starting_at` is inclusive and `ending_at` is exclusive.

**Rows.** The `results` list of a bucket takes one of three forms. It is empty when the bucket has no data. It holds one combined row when the request omits `group_by[]`, the parameter that splits each bucket by dimensions such as model. It holds one row per group when grouping is requested, up to the top 100 groups in that bucket. Groups past the cap are absent, and no remainder row stands in for them.

Every row states cost twice, as strings in fractional cents:

| Field | Meaning |
|---|---|
| `amount` | After discount, before credits |
| `list_amount` | List price, before discount |

The `currency` field names the currency of the cost, and at present it is always `"USD"`.